# Choosing `view=full` or `view=basic` for memory calls on Amazon Bedrock

The beta Retrieve a Memory endpoint of the Claude API on Amazon Bedrock accepts an optional query parameter named `view`, of type `BetaManagedAgentsMemoryView`. It decides whether a `memory` or `memory_version` in the response comes with its `content`, which for a memory is the text of the document kept in the memory store. The default depends on the kind of operation:

| Operation | Default `view` |
|---|---|
| Retrieve | `full` |
| List | `basic` |
| Create | `basic` |
| Update | `basic` |

**You need to read one memory's text.** Call Retrieve a Memory and leave `view` out. Retrieve operations default to `full`, so `content` arrives with no extra parameter.

**You only need to know whether a memory changed.** Add `view=basic` to the retrieve request. The `content` field comes back as `null`, while `content_size_bytes` and `content_sha256` are set in every response. Compare them with the values that you stored earlier and fetch the text only when they differ.

**You need the text of many memories.** A list operation starts from `basic`, so ask for `full` explicitly. That choice has a limit: with `full`, a list operation returns at most 20 items per page. Reading 100 memories this way takes at least five pages.

**You just created or updated a memory.** These operations default to `basic`, so the response has a `null` `content` unless you request `full`. A `null` there reflects the view in use and says nothing about whether the memory has text; `content_size_bytes` is still filled in.